**Decision guide: plugins, marketplaces and skills in Claude Code**

**You installed a plugin from `/plugin`. Is a reload required?** Not always. Since Claude Code 2.1.221, plugins activate immediately when that is safe; earlier versions always required `/reload-plugins`.

**The local marketplace catalog may be out of date.** A marketplace is the catalog that plugins are installed from. In 2.1.221 and later, `/plugin install` refreshes a stale catalog and tries again before it reports that a plugin was not found.

**Your plugin's skill sits at the plugin root.** Use `"."` as the `skills` path, which 2.1.221 began accepting.

**You are choosing a name for a plugin or marketplace.** Run `claude plugin validate`. Version 2.1.221 added warnings for names that Claude Desktop's managed marketplace sync would reject.

**You need to allow or block an entire GitHub org.** Use an owner wildcard of the form `"owner/*"`. Version 2.1.223 added these entries to two managed settings, `strictKnownMarketplaces` and `blockedMarketplaces`, and each wildcard applies to all marketplace repos under that org.

**A skill is marked `disable-model-invocation` and Claude tries to invoke it.** The attempt is refused. As of 2.1.222, the refusal tells Claude to ask you to run the skill rather than replicate its workflow.

**Your prompts may have been written for older models.** The `claude-api` skill gained a `prompt-audit` subcommand in 2.1.221. It audits both prompts and tool descriptions for patterns written for older models.